**What should I check before moving a Go service to the SDK for Claude API version `2026-10-21`?**

*Our CI image has an older toolchain, and we import the Vertex and Bedrock packages.*

Two Go-specific changes touch that setup. First, this release of Anthropic's Go SDK needs Go 1.25 or later, so update CI and developer machines that run anything older. Second, `vertex.DefaultVersion` and `bedrock.DefaultVersion` no longer exist. Search your code for both identifiers and remove the references, because they won't compile against the new release. These are in addition to the upgrade's other changes, such as a client holding only one credential.